# Questions and answers: how Claude Approvals reaches a decision for a changed file

**Which policy file decides when a repository has several?**
Claude Approvals starts in the changed file's directory and climbs toward the root. The decider is the first `.claude/approvals.yml` on the way up that enforces, covers the changed file, and holds a rule with a `verdict` key applying to that file. A verdict says what Claude does and who has to approve.

**Does the closest file always win, then?**
Only if it meets those conditions. A nearby file that is not enforcing, or has no applicable rule with a `verdict`, is passed over. A parent can also bypass a nearer file with `nested: bypass`.

**What happens when a file matches more than one rule?**
Approvals takes the strictest of the verdicts that apply.

**Is there a concrete case?**
The starter policy has a rule for every file that lets one person suffice when Claude's review passes. It also has this rule:

```yaml
  - purpose: "A change in a .claude folder takes two people."
    paths: ["**/.claude/**"]
    nested: inherit
    verdict: { claude: comments, seats: 2 }
```

With the policy enforced, a file under any `.claude/` directory matches both rules, so two people are needed even after a passing review. The policy file is one of those files.

**What does `nested: inherit` add to that rule?**
Once the policy is enforced, it keeps the rule in force in subdirectories that have their own policy file, even though such a file may otherwise ask for less than the root.